**Questions and answers: running the advisor tool in bulk**

The advisor tool is a Claude Platform beta (Messages API tool type `advisor_20260301`, header `advisor-tool-2026-03-01`). An executor model carries out the task and can turn to a stronger advisor model, such as `claude-opus-5-6`, for strategy.

**Can advisor requests go through batch processing?**
Yes. Batches support the tool, and the `usage.iterations` array is reported separately for every item. Entries of type `advisor_message` are billed at the advisor's rates, and entries of type `message` at the executor's.

**Does token counting predict the whole cost beforehand?**
No. When a request includes the advisor tool, the count covers the executor's first-iteration input tokens and nothing more. To approximate the advisor's input, count the same messages with `model` set to the advisor model. The result is only rough.

**What is the counting call named?**

| Interface | Call |
| --- | --- |
| HTTP | `POST /v1/messages/count_tokens` |
| Python | `client.beta.messages.count_tokens()` |
| TypeScript | `client.beta.messages.countTokens()` |
| Go, C# | `client.Beta.Messages.CountTokens()` |
| CLI | `ant beta:messages count-tokens` |

**Why does the first iteration tell only part of the story?**
A single turn can contain a lot of activity. The executor may search the web, consult the advisor and call custom tools in that one turn, and the advisor's plan can influence which tools follow. Each executor iteration re-sends the growing conversation, so the per-iteration usage is the breakdown to use for cost tracking.

**Is a response complete if the advisor call has no result?**
It is not. A `server_tool_use` block with no result and `stop_reason: "pause_turn"` marks a dangling call in a turn where no client tool awaits your result. The advisor does its work when that turn is resumed.